**Component View and Client View compared: setting a Zoom tracking ID**

A tracking ID, as described in the Meeting SDK Web reference of the partner-built Zoom plugin (in Anthropic's knowledge-work-plugins GitHub repository), identifies users across sessions. It serves analytics and tracking by letting an application identify the users who join meetings from it. The reference shows how to set one in two views of the SDK, Component View and Client View.

Component View uses an awaited call on a `client` object:

```javascript
await client.join({
  sdkKey: SDK_KEY,
  signature: signature,
  meetingNumber: meetingNumber,
  userName: 'User Name',
  trackingId: 'your-tracking-id-here'
});
```

Client View calls `join` on `ZoomMtg`:

```javascript
ZoomMtg.join({
  sdkKey: SDK_KEY,
  signature: signature,
  meetingNumber: meetingNumber,
  userName: 'User Name',
  trackingId: 'your-tracking-id-here'
});
```

What the two snippets share is the options object. Each one carries five fields in the same order: `sdkKey`, `signature`, `meetingNumber`, `userName` and `trackingId`. In both, the tracking ID is a string, shown with the placeholder `'your-tracking-id-here'`, and it is supplied at the moment of joining the meeting.

They differ in the call that receives those options. The Component View example is `await client.join({...})`, while the Client View example is `ZoomMtg.join({...})` and is written without `await`. As far as these examples go, a developer who moves from one view to the other keeps the field name `trackingId` and its four companion fields unchanged, and changes only the call around them.